# Worked example: moving Claude Code Action from the Anthropic API to Vertex AI

A team runs Claude Code Action, the Claude Code action for GitHub pull requests and issues, with its default authentication method, the direct Anthropic API. Their workflow step supplies a key through the `anthropic_api_key` input:

```yaml
- uses: anthropics/claude-code-action@v1
  with:
    anthropic_api_key: ${{ secrets.ANTHROPIC_API_KEY }}
```

They now want to reach Claude through Google Vertex AI, which uses OIDC (OpenID Connect) authentication. Following the documented Vertex AI example, they make three changes.

First, they add a step that authenticates to Google Cloud with `google-github-actions/auth@v2`. It receives `workload_identity_provider` from the secret `GCP_WORKLOAD_IDENTITY_PROVIDER` and `service_account` from `GCP_SERVICE_ACCOUNT`.

Second, they add the step with id `app-token`, which generates a GitHub App token through `actions/create-github-app-token@v2`. The Bedrock and Microsoft Foundry examples contain this same step, also positioned between the cloud login and the action.

Third, they select the provider with `use_vertex: "true"` and give a Vertex-style model name. The equivalent inputs for the other providers are `use_bedrock: "true"` for Amazon Bedrock and `use_foundry: "true"` for Microsoft Foundry.

```yaml
- name: Authenticate to Google Cloud
  uses: google-github-actions/auth@v2
  with:
    workload_identity_provider: ${{ secrets.GCP_WORKLOAD_IDENTITY_PROVIDER }}
    service_account: ${{ secrets.GCP_SERVICE_ACCOUNT }}

- name: Generate GitHub App token
  id: app-token
  uses: actions/create-github-app-token@v2
  with:
    app-id: ${{ secrets.APP_ID }}
    private-key: ${{ secrets.APP_PRIVATE_KEY }}

- uses: anthropics/claude-code-action@v1
  with:
    use_vertex: "true"
    claude_args: |
      --model claude-4-0-sonnet@20250805
    # ... other inputs
```

The team also grants `id-token: write` in the workflow's permissions, since OIDC requires it.